For a single trial run, Fatima wants the coding agent to stop after two hours at most, and she would rather not edit shared files that her teammates also use.

The Long-Horizon Coding Agent Demo, Anthropic's archived repository from AWS re:Invent 2025, allows that. Its configuration variables are set in the `Makefile` or via the environment, and any of them can be overridden on the command line:

```bash
make launch PROJECT_NAME=myapp SESSION_DURATION_HOURS=2.0 DEFAULT_MODEL=us.anthropic.claude-opus-4-6-v1
```

In this example `PROJECT_NAME` picks the build plan (`myapp` is a placeholder), `SESSION_DURATION_HOURS=2.0` sets the maximum session length in place of the default 7.0, and `DEFAULT_MODEL` gives the Bedrock model ID. To see all current values, Fatima runs:

```bash
make show-config
```